`hasattr(content, "citations") and content.citations` is the guard to use when reading citations from a Claude API response with the Anthropic Python SDK. Not every content block has citations, so the check comes before the inner loop. Inside it, keeping only citations whose type is `page_location` selects those that point to PDF pages. The Claude Cookbook's Citations notebook applies this pattern to `response`, the result of a `client.messages.create` call to `claude-sonnet-5-5` with citations enabled on a PDF.

```python
pdf_citations = []
for content in response.content:
    if hasattr(content, "citations") and content.citations:
        for citation in content.citations:
            if citation.type == "page_location":
                pdf_citations.append(citation)
```